Step 9.7 of the fictional Acme Insurance manual in the desk_agent eval (anthropics/claude-cookbooks) sets how rental is paid. Rental is payable only when the policy has a rental endorsement. Payable days are calendar days, starting at the later of rental pickup and delivery to the shop and ending at the earlier of rental return and repair completion or settlement. The daily rate is whichever is lower, the billed rate or the daily limit, and the total cannot exceed the aggregate limit. The manual's own example counts May 3 to May 10 as 7 days.